A manufacturer operates several maintenance agents on self-hosted Claude Managed Agents. Their equipment data sits behind MCP servers that an authorization server protects. So far, an engineer has obtained a token by hand and supplied it for the agents to use.

Workload authorization grants replace that step. They were added to self-hosted Claude Managed Agents in beta on December 9, 2026, as part of agent identity. With them, your server can get an OAuth access token for each agent, in place of a token that you supply.

For the manufacturer, the server obtains one token for the pump-monitoring agent and another for the agent that plans inspections. Each agent can then call the MCP servers that the authorization server protects, and the engineer stops providing a token for those calls.